Archera's Guaranteed Commitments, standard cloud commitments that Archera stands behind, come with a stated protection against shifts in usage. Archera says that when a customer's usage changes, it does one of two things: it rebates what the customer doesn't use, or it releases the customer from the commitment entirely. Archera makes this claim in its Claude marketplace listing.